A `transparency_log_leaf_index` value tells you where to look in the Access Transparency transparency log (beta); it proves nothing alone. Before treating the Activity Feed event as committed in the log, verify inclusion, using the index as `leaf_index` on the Compliance API's `GET /v1/compliance/transparency_log/inclusion`. The anomaly worth escalating is an event whose index is present but whose inclusion proof still cannot be fetched long after a covering checkpoint should have been published.